**When Bash should keep prompting**

A script that opens files on its own slips past `Edit(/legacy/**)`, a deny rule that reaches only Claude's file tools and recognized shell commands. That gap matters when many writing agents (separate Claude workers) run at once. Accept-edits mode does not silence shell prompts for `rsync`, `scc`, `python3` scripts, build and test commands or work outside the workspace, though a user may write allow rules for commands they trust. The Code Modernization plugin's README names two steps where Bash should stay on a prompted permission mode: `reimagine` phase E and `uplift` step 5b.